**Code review: progress handling in a Python MCP SDK client**

A pull request adds progress display to a Model Context Protocol (MCP) client written with the Python MCP SDK. The server's `research` tool already reports its progress with `await context.report_progress(20, 100)`, a method that takes a current value and a total value. The submitted client code reads:

```python
async def print_progress_callback(
    progress: float, total: float | None, message: str | None
):
    percentage = (progress / total) * 100
    print(f"Progress: {progress}/{total} ({percentage:.1f}%)")

await session.call_tool(
    name="research",
    arguments={"topic": "tides"},
)
```

**Comment 1: `total` is unchecked.** The signature is right for a progress callback: an async function with `progress: float`, `total: float | None` and `message: str | None`. The body ignores what that signature says. This particular tool sends 100 as its total, but the type allows `None`, and dividing by `None` fails. Guard the calculation with `if total is not None`, and show only the raw `progress` value otherwise.

**Comment 2: the callback is never attached.** A progress callback is supplied on each individual tool call through the `progress_callback` argument. That differs from the logging callback, the function that handles server log messages, which is given when the session is created with `ClientSession(read, write, logging_callback=logging_callback)`.

The revised version addresses both points:

```python
async def print_progress_callback(
    progress: float, total: float | None, message: str | None
):
    if total is not None:
        percentage = (progress / total) * 100
        print(f"Progress: {progress}/{total} ({percentage:.1f}%)")
    else:
        print(f"Progress: {progress}")

await session.call_tool(
    name="research",
    arguments={"topic": "tides"},
    progress_callback=print_progress_callback,
)
```

With this change, the server's report of 20 out of 100 is displayed as 20.0%.